A second cache write is an expense that hand-written retry code can avoid when it resends a declined Claude API request to a different model. To skip the charge, the developer must redeem fallback credit after the refusal (the safety classifier's decline). Apps that have Resumable Messages turned on work with something else, because there the token to resume on another model takes the place of the fallback credit token.